**Building a model picker for an internal tool. Can my code ask Anthropic what a given Claude model supports, rather than me reading spec tables?**

Yes, that is a job for the Models API, which lets you query the limits and capabilities of Claude models programmatically. For Claude Opus 5, the Claude API model ID is `claude-opus-5`. As a reference point while you build, its published specifications include a 1M-token context window, a 128K-token max output on the synchronous Messages API, adaptive thinking (the model decides how much to think), and text and image input with text output. Have the picker get limits and capabilities from the Models API instead of from values typed into your code.